Mei tests web apps for a living, and she wants every checklist item to count as failed until the coding agent has looked at proof.

The Default-FAIL contract in the anthropics/cwc-long-running-agents repository follows that rule. Every criterion starts as `false`, and the agent can't mark it passing without opening evidence first. In Claude Code, two files implement it together: `hooks/track-read.sh`, which holds the patterns for files that count as evidence, and `hooks/verify-gate.sh`. Enforcement is by hook, so the rule is structural and does not depend on a request in the prompt. If Mei's team builds on the Agent SDK instead, the equivalent is a `PreToolUse` callback. The shipped hook is intentionally simple, and comments in `verify-gate.sh` list the gaps a production version would close.